Before she approves any new tool, the IT administrator at a machine shop lists what it has to talk to. Her question is simple: which of the shop's systems can Claude reach directly?

The Claude for Manufacturing plugin from Anthropic comes with four connectors, the links between Claude and a company's existing systems. They are:

- Autodesk Fusion
- Infor
- Microsoft 365
- Oracle NetSuite

The connectors matter because the plugin drafts quotes, quality reports, and supplier requests from the systems a business already runs. She can compare her list against these four names. For anything left over, Anthropic gives another route: save regular exports from that system to Microsoft 365, and Claude works from the files. The plugin, which also has 17 skills, is available on Team and Enterprise plans.